# How to Set Up Headers and the Delegate in a Zoom Video SDK for Windows Project

These steps follow the Windows build errors guide in the Video SDK skill of the partner-built Zoom plugin (GitHub repository anthropics/knowledge-work-plugins).

**1. Arrange the folders.** Place your `.cpp` file, your `.vcxproj` file and `config.json` in the project root. Next to them, create `SDK/` with the subfolders `h/` for headers, `lib/` for libraries and `bin/` for DLLs.

**2. Check the header folder.** `SDK/h/` should contain `zoom_sdk_raw_data_def.h`, `zoom_video_sdk_delegate_interface.h`, `zoom_video_sdk_interface.h` and `zoom_video_sdk_api.h`. It should also have a `helpers/` subfolder with more `.h` files. Add both locations to Additional Include Directories:

```
$(SolutionDir)SDK\h
$(SolutionDir)SDK\h\helpers
```

**3. Include headers in order.** The guide marks include order as critical because the SDK headers have dependency issues. `<windows.h>` comes first, `<cstdint>` comes second, and the SDK headers follow (the guide's full listing places standard library headers such as `<string>` between them):

```cpp
#include <windows.h>           // MUST be first
#include <cstdint>             // MUST be second (for uint32_t)

// SDK headers
#include "zoom_video_sdk_api.h"
#include "zoom_video_sdk_interface.h"
#include "zoom_video_sdk_delegate_interface.h"
#include "zoom_sdk_raw_data_def.h"    // For YUVRawDataI420
```

**4. Implement the whole delegate.** The delegate is your class derived from `IZoomVideoSDKDelegate`, whose methods are the SDK's required callbacks. All 80+ of them need an implementation, even an empty one. Leaving any pure virtual method out produces `error C2259: 'MyDelegate': cannot instantiate abstract class`.

**5. Finish the other two items in the guide's summary.** The guide condenses its advice into four points. Include order and the 80+ delegate methods are two of them; the remaining two are linking `sdk.lib` and copying the DLLs to the output directory.